When Claude Code sends a streaming request and no response headers come back, it doesn't sit through the whole request timeout set by `API_TIMEOUT_MS`. A separate deadline for the first byte cuts the attempt off, and the request goes out again provided the retry budget has room. If the retry also gets no headers in time, the turn stops. The error lists how long the attempts waited, in wording such as "waited 3m, then 10m on the retry", and it begins with `API Error: No response from API`. Setting `CLAUDE_CODE_RETRY_WATCHDOG` makes Claude Code keep retrying instead.